A request to the Compliance API remote session list that names no organization returns sessions from all claude.ai organizations readable by the key, because organization-wide scope is the default. A Claude Enterprise reviewer who wants only some of those organizations can name them in the request to `GET /v1/compliance/apps/sessions/remote`, as many as 500 at once. The query parameter that carries those values is `organization_ids[]`.